**Q: Pretty new to all this. One of my agents writes integration code and ought to read a library's current docs while it works. Is there something built in for that on self-hosted Claude Managed Agents?**

There is: the `web_search` and `web_fetch` tools, which let an agent search the web and read pages through your inference provider. Reading current documentation is one of the cases they fit, along with researching a topic. They also let agents that you move over from the hosted service keep their web access.

Two things to know first. A self-hosted server has both tools off by default, so the operator must enable them. And if search queries and URLs must stay under your control, these tools are the wrong choice; give agents web access through your own MCP server instead.